# How to keep Chrome connected in every Claude Code session

Claude Code drives a browser through the Claude in Chrome extension (version 1.0.36 or later). It requires a Pro, Max, Ultra, Team, or Enterprise plan and a `/login` sign-in. Starting with `claude --chrome` connects the browser, and the **Enabled by default** setting removes the need to type that flag each time.

**1. Turn the setting on.** The CLI and VS Code share one setting, so change it wherever you happen to be:

- In the CLI, run `/chrome` and choose the option that turns Chrome on by default.
- In the VS Code extension, type `/chrome` in the prompt box and flip the **Enabled by default** switch on.

**2. Or answer the startup dialog.** When you start `claude`, a dialog titled "Claude in Chrome extension detected" may appear, and it writes to the same setting. **Yes, use my browser** turns the setting on and connects the session you are starting. **No, keep browser tools off** turns it off, and so does pressing Esc. After either of those, Claude Code no longer offers to set up Chrome. Run `/chrome` to reverse your answer for later sessions.

**3. Check your version for VS Code.** On Claude Code v2.1.287 or later, every VS Code session connects to the browser as it starts, which lets Claude browse before you have typed `@browser` in the prompt box.

**4. Skip Chrome once when you don't want it.** This command starts a single CLI session without the browser and leaves the setting on:

```bash
claude --no-chrome
```

Expect higher context usage with the setting on, because the browser tools and their instructions stay loaded.